A freelance illustrator works on a Mac and wants to text her coding assistant from her phone, but she has no wish to rent a server or babysit a daemon just to pass messages along. The iMessage plugin for Claude Code fits that wish. It is one of Anthropic's channel plugins in the claude-plugins-official repository, kept in the `/external_plugins` folder with the Discord, fakechat and Telegram channel plugins, and it connects iMessage to a Claude Code assistant.

The plugin uses no external server and has no background process to keep alive: it reads the Messages database on her Mac and sends through Messages.app. Her studio partner cannot use it on his Windows laptop, because the plugin is macOS only. She installs it from a Claude Code session:

```
/plugin install imessage@claude-plugins-official
```